**Trying sign-in changes without risking Monday morning**

Ingrid manages systems for a retail chain and tests Claude sign-in changes late on Sundays, against the live setup, hoping nothing breaks.

A second identity provider (another single sign-on application) removes that gamble. A Claude parent organization enrolled in centralized management can connect more than one, a beta feature on Enterprise plans and Claude Platform. Ingrid could connect Okta Preview for a sandbox domain and try changes there without touching sign-in for the main domain.

The same feature suits two other plans on her list. An acquired company can keep its own identity provider on its own domain, for example Microsoft Entra, while the main domain stays on Okta. A migration can also go in stages: connect the new identity provider alongside the old one, move each domain when it's ready, then delete the old one.